**Q: Besides things that break, do I gain anything for multi-stage conversations by moving from Claude Sonnet 5 to Claude Sonnet 5.6?**

You gain two ways to adjust a conversation after it has started. On Claude Sonnet 5.6, you can add system messages partway through, for example to give new instructions when an onboarding flow reaches its billing stage. You can also change tools partway through, a capability that is in beta. Both are also new if you come from Claude Sonnet 4.6, Sonnet 4.5, Sonnet 4 or Haiku 4.5.

Take care when removing a tool. Simply dropping it from the request counts as an edit to earlier turns, and Claude Sonnet 5.6 might keep calling it. Use a `tool_removal` block, also in beta.